A machine learning engineer at an insurance firm added a workaround for a quirk in one model. With an upgrade coming, she wonders whether such patches age well.

Anthropic has reported its own case. On Claude Sonnet 4.5, an agent would rush to finish as it neared the end of its context, cutting work short rather than using the room it had left, a pattern called "context anxiety." Anthropic's fix was to add context resets to the harness, the software that calls the model, which assumed that Claude needed help staying coherent near the limit. On Claude Opus 4.5 the behavior was gone and the resets were just overhead. Anthropic's Applied AI team cites this, in its case for Claude Managed Agents, to show that an agent breaks down when its harness doesn't evolve alongside model intelligence.